The baseline in `/claude-api latency-optimize`, meaning the current setup of a Claude API application, is timed again whenever the claude-api skill's latency workflow evaluates a change. Both are measured within one run, on the same tasks, from the same client. An earlier number is never the reference point, since traffic load and time of day move latency. When the gap between baseline and change falls inside the noise, the verdict is "can't tell".